**Repeating a prompt in an open Claude Code session**

Watching a deployment means asking the same question many times. Claude Code can repeat the prompt for you through the bundled skill `/loop`, which takes an interval and a prompt, as in `/loop 5m check if the deploy finished`. Typing `/proactive` invokes the same skill, because it is an alias. The repetition depends on the session: the prompt keeps rerunning only as long as that session remains open.